**Order of operations check: make the Enterprise Admin API key in claude.ai first, then switch on the APIs it will call?**

Reverse that for two kinds of scope. When an Enterprise Admin API key for a Claude Enterprise organization will carry Compliance API scopes, the Compliance API has to be enabled before you create the key. When it will carry `read:analytics`, get access to the Claude Enterprise Analytics API before you create it. A key that needs both kinds has both prerequisites. Finish them up front, since scopes can't be added to an Enterprise Admin API key once it exists.